**I can't find the Claude Science desktop app among our machine-wide Windows installs. Where does it put itself?**

It isn't a machine-wide install. On Windows, the now-closed Claude Science desktop app installs per user, with the program in `%LOCALAPPDATA%\Programs\ClaudeScience`. Its registration is per user as well: it appears under **Settings > Apps > Installed apps** for the signed-in user. While taking inventory, look for two more items. Launch logs and state are written to `%LOCALAPPDATA%\ClaudeScience`, and the app maintains a sandbox state folder under `%LOCALAPPDATA%`. These are separate from the default data folder, `%USERPROFILE%\.claude-science\`.